GCC 13 and Clang are the C and C++ compilers pre-installed in a cloud sandbox, the Anthropic-hosted Linux container used by `cloud` environments in Claude Managed Agents (beta). Builds for those languages can go through make, CMake or Ninja. Two more compiled languages are included: Rust, as the stable toolchain provided through rustup with Cargo, and Go at version 1.27 with Go modules.